# Glossary: files and arguments you meet when adopting the Anthropic Terraform provider

**`.terraform.lock.hcl`.** This file records the provider release that `terraform init` selected, which is the newest one at that moment. Once it is committed, every machine uses the same release until `terraform init -upgrade` runs.

**`import` block.** This block brings an existing object under Terraform management. Its `to` names the resource address, and its `id` holds the object's import ID:

```hcl
import {
  to = anthropic_workspace.research
  id = "wrkspc_01AbCdEf23GhIj"
}
```

All resources listed on the "How the Terraform provider behaves" page support importing.

**Import ID.** This is the value that identifies the object to import. Each resource's reference page on the Terraform Registry, under `anthropics/anthropic`, shows its import ID.

**Generated configuration.** This is the resource block that Terraform writes for an `import` block when you run `terraform plan -generate-config-out=generated.tf`.

**Write-only argument.** An argument of this kind has a name ending in `_wo`. Vault credentials and a deployment's GitHub repository take their secrets through write-only arguments. An import can't bring secrets over, so you supply them by hand.

**`file` block.** A skill's files go in its `file` blocks. Skill files can't be imported, so these blocks also need your input after an import.

**`mcp_servers`, `mcp_server_url` and `token_endpoint`.** These hold URLs, the first on agents and the other two on vault credentials. URLs are sensitive, which is why generated configuration shows them as `null` until you fill them in.